**What broad areas does policy-lookup expect questions in?**

The policy-lookup skill, part of the human-resources plugin in Anthropic's anthropics/knowledge-work-plugins repository, sorts common policy topics into seven areas: PTO and Leave, Benefits, Compensation, Remote Work, Travel, Conduct and Growth. Each area comes with a short list of typical subjects. Parental leave appears under PTO and Leave, for example, per diem under Travel, and tuition reimbursement under Growth. The skill presents these seven under the heading "Common Policy Topics", and it also says that users can ask any policy question in plain language.